**Event ordering when a tool result and system context go out together**

*Does order inside one request matter? My Claude Managed Agents session is blocked on a custom tool, and I have both the result and a new system note to send.*

It does. While a session is idle with `stop_reason: requires_action`, meaning it is blocked on `user.custom_tool_result` or `user.tool_confirmation`, a `system.message` is accepted only when it trails a tool result event in the same request. Put the result first and the system note after it. A `system.message` sent alone, or alongside a `user.message`, is rejected until the pending tool events are resolved. There is one exception: with async tools, it can also follow a `user.message` in the same request.